A freelance developer's expense agent gets back one response that asks for eight lookups at once. He wonders whether to answer with eight messages or one, and in what order to record things.

The Claude Cookbook's Python tutorial on programmatic tool calling (PTC), published November 24, 2025, handles this case. PTC lets code written by Claude call tools from the code execution environment, through the Claude API's beta messages API with `advanced-tool-use-2025-11-20`. In the tutorial's run on `claude-sonnet-4-6`, one response held eight content blocks, starting with a series of `get_expenses` calls. The loop first appends the assistant's content to `messages`, gathers every `tool_result` block in one list, and sends that list as a single user message:

```python
messages.append({"role": "assistant", "content": response.content})

tool_results = []
for block in response.content:
    if isinstance(block, BetaToolUseBlock):
        result = tool_functions[block.name](**block.input)
        tool_results.append(
            {
                "type": "tool_result",
                "tool_use_id": block.id,
                "content": json.dumps(result),
            }
        )

messages.append({"role": "user", "content": tool_results})
```

The sketch assumes that `tool_functions` maps names to local functions returning dicts or lists.